**Q: Jamf's AI scorecard: what is it, how long did it take, and who looks at it?**

A: The AI Department Scorecard is an interactive dashboard that Jamf, the Apple device management company, built with Claude. Anthropic's case study puts the build time at roughly eight hours and reports that all 16 department leaders reviewed it weekly. Jamf's AI program team used Claude to process data from Okta, the company's learning management system, usage reports and Jira into a self-contained HTML dashboard. According to the case study, the alternative would have been an engineering ticket and an estimated two to four weeks of development.